**Q: Am I right that in the Deal Desk workshop the memory store is mounted read-only, and the CSV files get attached no matter what the toggles say?**

Yes on both counts. When the Deal Desk app creates a Claude Managed Agents session, memory and files both go into the `resources` parameter. The memory store is added only when the Memory toggle in the "New Session" modal is on, and its access is `read_only`. Files are always mounted, with one entry for each ID in `ids.files`:

```ts
{ type: "memory_store", memory_store_id: ids.memoryStore, access: "read_only" }
{ type: "file", file_id, mount_path: "targets/0.csv" }
```

The first line is the memory entry. The second shows the shape of a file entry, with `mount_path` giving the location where the file is mounted.